**Q: I'd love to have several Claude Code agents working on my repo at once, but I assumed they'd all be editing the same files and stepping on each other. Is that just unavoidable?**

It's avoidable with worktree isolation. In this Claude Code mode, Claude runs in a separate git worktree under `.claude/worktrees/`, and its changes stay on a separate branch in a separate directory. Agents running in parallel therefore each edit their own copy of the files instead of one shared copy. Enable it with the `-w` flag, or put `isolation: worktree` in the config of a subagent, which is a specialized assistant that works on a delegated task in its own context window.